Questions or a brief outline sometimes come back instead of finished slides when you ask Claude for a presentation. That can happen when the request is short: Claude may check a few points with you or offer an outline for your reaction. A request packed with information may lead Claude to start building at once. Either response is expected behavior in Claude Slides.